**Our Google Cloud project is protected by VPC Service Controls. Anything special for turning on data sharing with Claude Opus 5.6?**

Yes, there's an additional step. By default, VPC Service Controls blocks data sharing, the setting that gives Anthropic access to your Claude Opus 5.6 prompts and responses on Claude Models on Google Cloud (Google managed). To get it allowed for a protected project, file a support case with Google Cloud.

Account for this when scheduling a rollout. Claude Opus 5.6 answers requests with a 403 error mentioning `requires data sharing` as long as the setting is off, unless the project is approved to use that model with zero data retention.